How much independence an AI agent receives on a team of people and agents should match how reliable it has shown itself to be, and any later increase should be an intentional choice by the team. Claude Academy teaches this approach in "Building Effective Human-Agent Teams," where it appears under the heading of building trust over time.